A platform engineer owns a dozen services that all need the same style rules, plus one app stuck on a library that has been deprecated. Doing each by hand in its own chat looks tedious.

Anthropic lists both situations among its example uses for the redesigned Claude projects, in beta on Team and Enterprise plans, where one conversation drives several parallel threads of work. If he asks Claude to bring every service up to a new lint config, Claude runs a thread for each repository, and each thread has its own pull request.

The migration follows a similar pattern. Asked to move an app off a deprecated library, Claude splits the work into threads that follow the project's instructions. New bugs that the engineer comes across go into the same conversation.